`/chat/completions` on the LiteLLM gateway is one of its OpenAI-format routes, and these routes affect how Claude's thinking streams. While Claude thinks, the Claude API emits empty events to keep the stream open. LiteLLM's OpenAI-format routes drop those events, so the client never receives them. A long period of thinking can then end in a timeout. The risk exists regardless of what the interface displays, so an app that never shows thinking summaries is exposed as well.